**Showing a whole agent team at work**

For a newsroom demo, Hannah wants the audience to see an editor agent and each helper it spawns typing live. She doesn't know the helpers' thread ids in advance.

Claude Managed Agents (beta) announces them. The pattern is one stream per thread: read the session-level stream for the coordinator, and whenever `session.thread_created` arrives with `session_thread_id` and `agent_name`, attach a watcher in a background thread. In Python (`anthropic>=0.118.0`):

```python
import threading

BETAS = ["managed-agents-2026-04-01"]

def watch_child(thread_id, agent_name):
    with client.beta.sessions.threads.events.stream(
        thread_id, session_id=session.id,
        event_deltas=["agent.message"], betas=BETAS,
    ) as s:
        for ev in s:
            if ev.type == "event_delta":
                print(agent_name, ev.delta.content.text)
            elif ev.type in ("session.thread_status_idle", "session.thread_status_terminated"):
                break

with client.beta.sessions.events.stream(
    session.id, event_deltas=["agent.message"], betas=BETAS
) as stream:
    for ev in stream:
        if ev.type == "session.thread_created":
            threading.Thread(
                target=watch_child,
                args=(ev.session_thread_id, ev.agent_name),
                daemon=True,
            ).start()
        elif ev.type in ("session.status_idle", "session.status_terminated"):
            break
```

Separate streams are necessary because each connection previews only the thread it reads. The previews are best-effort; the buffered `agent.message` holds the complete text.